A release manager notices that incidents get diagnosed faster now that Claude investigates alerts. What she cannot tell her leadership is whether the speed has made the system any safer.

Anthropic's On-Call Kit answers this with a "bad change escaped" counter, described in its `eval/replay.md`. The counter is whatever a team's own equivalent is of "PRs reverted because a bad merge got through". The kit leaves the exact definition to each team, so the release manager picks the event that fits her process.

The document calls this counter the north-star number, because it measures whether faster triage is actually protecting the system. It should be trended on a dashboard that humans already look at. The counter is one of three weekly operational metrics in the kit, alongside on-call health and the rubber-stamp fraction.